**I've always figured a skilled user gets the answer from Claude in one prompt, and follow-ups mean I failed. Right?**

The evidence doesn't support that view. In Anthropic's AI Fluency Index (February 2026), which measured 11 collaboration behaviors in multi-turn Claude.ai conversations, iteration and refinement was the single strongest correlate of all the other fluency behaviors. Iterating means building on earlier exchanges to improve the work, as opposed to accepting the first response and moving to a new task. The report advises seeing Claude's initial reply as only a starting point: ask follow-up questions, push back on parts that don't feel right, and refine what you're looking for. The link is a correlation, so iteration wasn't shown to cause the other behaviors.